Organizations holding an existing Anthropic commitment have the option of applying it to a finance and accounting platform sold through the Claude Marketplace. The option depends on such a commitment already being in place, and the listing suggests contacting the team to work out the right path for a given organization. The product that can be purchased this way is BlackLine Systems.